**Did the Rust SDK ever send `files-api-2025-04-14`?**

*We're auditing a Rust service and a Java service for the legacy Claude Files API header. Which versions do I flag?*

For Rust, flag none on the SDK's account. Its beta namespace hasn't sent that header since 0.1.0, which was the first release. For Java, flag anything before 2.59.0, the release in which the beta namespace stopped sending it.

Both languages reach the Files API through method calls: `client.files()` is the stable namespace, and `client.beta().files()` is the one for Files features in beta. They differ in how a beta name is added, with `.addBeta()` in Java and `.add_beta()` in Rust. Search for those calls too, in case someone passes the old header name explicitly.